Tomás took over a marketing team's reporting when a colleague left. The warehouse has hundreds of tables that he has never seen, and he needs to learn where the weekly campaign dashboard gets its numbers. He doesn't know which end to begin from.

The `/explore-data` skill of Anthropic's Data Analyst plugin addresses this under lineage, meaning how tables feed into one another. In an unfamiliar data environment, the skill tells Claude to start with the "output" tables, which are the ones that reports or dashboards consume. The next step is to trace upstream by asking, "What tables feed into them?"

For Tomás, the starting point is whichever tables the campaign dashboard reads. From there the exploration works backward to the tables that supply them, instead of beginning at the raw data and working forward.